Building an AI sales agent and then operating it can be done entirely inside a conversation with Claude, using ordinary English requests rather than a dashboard. That is what the Claude marketplace listing for MyChatBot describes. The piece that makes it possible is the MyChatBot connector, which lets a business create and manage its MyChatBot sales agent from the Claude chat itself.